**Q: Can dynamic filtering be switched off without dropping back to the 2025 web fetch version?**

It can. Set `"allowed_callers": ["direct"]` on the web fetch tool in your Claude Messages API request, shown here in Python:

```python
tools=[
    {
        "type": "web_fetch_20260318",
        "name": "web_fetch",
        "allowed_callers": ["direct"],
    }
]
```

Dynamic filtering is the feature in which Claude runs code to filter fetched content before it enters the context window. It is also the reason `web_fetch_20260209` and later versions are not eligible for Legacy ZDR or EFS ZDR by default (ZDR stands for Zero Data Retention). Apart from that, web fetch is ZDR eligible, with restrictions that apply to Covered Models. Turning the filtering off means giving up the token reduction it provides.